**`can_use_tool` on `ClaudeAgentOptions` (Python Claude Agent SDK)**

The `can_use_tool` parameter of `ClaudeAgentOptions` registers the function that receives Claude's approval requests and questions. `ClaudeAgentOptions` is imported from `claude_agent_sdk`. The function is declared with `async def` and takes three parameters: the tool name, the input Claude is passing to the tool, and a context object. Its body prompts the user and returns an allow or deny result.

```python
from claude_agent_sdk import ClaudeAgentOptions


async def handle_tool_request(tool_name, input_data, context):
    # Prompt user and return allow or deny
    ...


options = ClaudeAgentOptions(can_use_tool=handle_tool_request)
```